**Recipe: hand a task to an agent whose MCP tools need a login**

Use this recipe when a Claude Managed Agents agent (beta, header `managed-agents-2026-04-01`) calls MCP tools that require authentication. It assumes the Python SDK and three existing resources: an agent, an environment, and a vault, which is the store that holds OAuth credentials. Amazon Bedrock users should expect the code to need changes.

**Step 1. Reference the vault at creation.** Add `vault_ids` beside the agent and environment IDs:

```python
vault_session = client.beta.sessions.create(
    agent=agent.id,
    environment_id=environment.id,
    vault_ids=[vault.id],
)
```

The tokens are refreshed by Anthropic on your behalf. Other SDKs spell the parameter `vaultIds` (Java), `vaultIDs` (PHP), `VaultIds` (C#) and `VaultIDs` (Go).

**Step 2. Send the work.** The session now exists but has no task, so give it a `user.message` event:

```python
client.beta.sessions.events.send(
    vault_session.id,
    events=[
        {
            "type": "user.message",
            "content": [
                {"type": "text", "text": "Summarize the open tickets."}
            ],
        },
    ],
)
```

**Variation: one call.** If the task is known up front, supply that first event in the create request through `initial_events` (`initialEvents` in Java and PHP, `InitialEvents` in C# and Go) and skip step 2.

**Variation: extra options.** The create request in step 1 also accepts `async_tools`, which lets the agent keep going while tool calls run, and `budget`, which caps spending in US cents (`"500"` is $5). Settle the budget question before step 1 runs. A session created without a budget can't be given one afterward.